**App registrations** > **+ New registration** in the Microsoft Entra admin center is where the application for the Microsoft 365 connector (Claude Desktop, Claude for Government) is created. Under **Supported account types**, the right choice is **Single tenant only - {your organization}**, which older portal versions call **Accounts in this organizational directory only (Single tenant)**. The **Redirect URI** field stays empty at this point, and selecting **Register** finishes the step.